**Q: Which match operators work with which identifier types in the Claude Office add-in's `access_policies`?**

An identifier inside a statement's resource has one of three types: `mip_label_guid` (the GUID of a Microsoft Purview sensitivity label), `mip_label_name` (its display name) or `file_path`. It carries exactly one operator, chosen from `equals`, `startsWith`, `endsWith` and `exists`. The first three take strings, while `exists` takes a boolean, with `false` meaning unlabeled and `true` meaning any label.

Not every pairing is supported. `mip_label_guid` accepts only `equals`, which is case-insensitive for GUIDs, and `exists`. `file_path` accepts only `equals` and `startsWith`. `endsWith` works only for `mip_label_name`.

```json
{ "type": "mip_label_guid", "equals": "<guid>" }
```